Multiome data that pairs RNA with ATAC may be held in separate AnnData objects or in one MuData object. In the MuData case, the `.h5mu` file is loaded with `md.read` after `import mudata as md`, and a `modalities` dictionary maps `"rna"` to `"rna"` and `"accessibility"` to `"atac"`. The data preparation reference in the scvi-tools skill of Anthropic's Bio-Research plugin passes this to the MultiVI setup call:

```python
scvi.model.MULTIVI.setup_mudata(mdata, rna_layer="counts", protein_layer=None, batch_key="batch", modalities={"rna": "rna", "accessibility": "atac"})
```